Before an iOS app does anything with a Zoom Contact Center channel, two setup rules apply according to the Zoom plugin's `contact-center/ios` skill, which counts both among its hard guardrails. Channels should be initialized in the item-based way. Ordering also matters: channel operations in the Zoom Contact Center SDK for iOS come only after the context has been set, and the type that has to be in place first is `ZoomCCContext`.